A 20 MiB `.pdf` downloads from a remote session in Claude Desktop while a 15 MiB image or a 2 MiB text file doesn't: that pattern shows size caps by file type. The cap is 1 MiB for text files, 10 MiB for images, and 25 MiB for `.pdf`, `.docx`, `.xlsx`, and `.pptx` files. These caps apply to downloads from SSH hosts and WSL Code sessions when `remoteFileDownloads`, read by Claude Desktop 5.1231.0 or later, is `limited`.